`runner-scaffold.mjs` is an eval runner scaffold for Claude-powered apps that makes two assertions by default. One verifies what served the requests, using the `model` value from the response rather than the config. The other confirms that request retries back off with jitter and are counted, not absorbed. A user-supplied eval runner needs both checks performed separately before hill-climbing, the loop of editing the app and re-running the eval.